A new version of the Model Context Protocol (MCP) is required for the move to stateless-by-default operation, because the change is fundamental and breaks backward compatibility. The break stands even though the design tries to keep existing functionality and use cases intact. The proposal that introduces it, by removing the state-establishing initialization handshake, is SEP-2575, which was created on 2025-06-18 and has since reached Final status.